# Troubleshooting: a Claude API memory store does not accept a new memory

**Applies to:** the beta Create a Memory endpoint, `POST /v1/memory_stores/{memory_store_id}/memories`, which stores a text document (a memory) at a path in a memory store.

When the request body seems to be the problem, check `path` and `content` against the rules below.

**Is the path shaped correctly?** It must begin with `/` and contain between 1 and 20 segments. The schema sets a minimum length of 2 and the pattern `^(/[^/ ]+)+$`.

| Path | Rule broken |
|---|---|
| `notes.md` | There is no leading `/`. |
| `/` | It is shorter than 2 and has no segment. |
| `/projects//notes.md` | One segment is empty. |
| `/projects/./notes.md` | A segment is `.`. |
| `/projects/../notes.md` | A segment is `..`. |

**Is the path too long?** The ceiling is 1,024 bytes.

**Does the path hide characters that are hard to see?** Control characters, format characters, the line separator U+2028 and the paragraph separator U+2029 are all forbidden. The path also has to be in Unicode Normalization Form C, so normalize names with accented letters before sending them.

**Does the store already use that path?** Paths are unique within a store. The comparison is case-sensitive, which means `/Plan.md` does not collide with `/plan.md`.

**Is the content too large?** A memory's UTF-8 text can be at most 100 kB, which is 102,400 bytes. Measure the encoded bytes, because a character count understates the size of non-ASCII text.